**`x-api-key`, `anthropic-version` and `anthropic-beta` together in one request**

`x-api-key`, `anthropic-version` and `anthropic-beta` form a complete header set for a direct HTTP call to a Claude Managed Agents (beta) endpoint such as agents or sessions:

```
x-api-key: <key>
anthropic-version: 2026-10-21
anthropic-beta: managed-agents-2026-04-01
```

The first line can be swapped for `Authorization: Bearer <key>`. The date `2026-10-21` is one example of a version value. None of the three items is optional. Memory store endpoints are the exception for the last line, where the value is `agent-memory-2026-07-22`.